**Q: Staring at a blank doc. How does a Claude API cost-optimization report begin?**

Open with your assumptions. The first section states five things: scope, quality bar, baseline, platform, and the pages you fetched along with their dates. Those pages include at least Anthropic's platform guide "Optimizing for cost and intelligence" and the Pricing page, since both are required before savings are sized.

The token profile comes second. The assumptions, the token profile, and the levers you chose, each with the measured expectation it carries, together form the first deliverable, called the cost profile and plan. That deliverable also names the levers deliberately skipped and the reasons. The second deliverable is the changes themselves, one diff per lever.